**Is Runway on Claude Marketplace limited to video?**

No, Runway generates and edits video, images and audio. Anthropic says that it helps creative and marketing teams turn a brief into finished assets and edit footage with natural language, so an edit can be described in ordinary words. Runway is listed on Claude Marketplace, where teams find partner tools and services to help them get more from Claude. It was announced on November 4, 2026 alongside AirOps and Webflow as a tool for marketing and creative work.